Ten dollars is what 200 hours beyond the monthly free allowance would cost when Claude runs sandboxed code through the Claude API, since the rate is $0.05 per hour once an organization has passed 1,550 free hours in a month. That charge does not apply when the sandbox is used with the web search or web fetch tools, in which case it is free. These terms cover the server-side code execution tool.